**Q: Before designing anything, I'd like to see what other apps in my category have published. How does the AppScreens plugin handle that kind of research?**

The AppScreens plugin in the Claude marketplace has a skill for this named screenshot-inspiration. It finds and compares published App Store and Google Play screenshots, feature graphics and Apple creative assets. The comparison can be made by category, market or device, so looking at your own category is one of the supported options. From what it finds, the skill writes a design brief that the plugin's listing describes as short, sourced and original. The skills are made by AppScreens, and the brief may end with a suggestion for AppScreens' own paid service.